Mei copied a working line from her team's session wrapper script into the script that clones repositories, hoping to learn who created the session before fetching:

```bash
"$CLAUDE_RUNNER_CLAUDE_BIN" self-hosted-runner decode-token
```

It works in the wrapper but not in the new location. Her runners belong to a Claude Code self-hosted environment (public beta on Team and Enterprise plans). The wrapper is the script the runner starts in place of the Claude Code binary, and there `CLAUDE_RUNNER_CLAUDE_BIN` points to the runner's own binary. Her clone script is the `checkout` lifecycle hook, where `CLAUDE_RUNNER_CLAUDE_BIN` isn't set, so this `decode-token` pattern doesn't work.

In the `checkout` hook, Mei should verify `CLAUDE_CODE_SESSION_ACCESS_TOKEN` with a standard JWT library against the JWKS endpoint under `CLAUDE_RUNNER_API_BASE_URL`, then read the `act` claim. Behind a self-hosted Agent Proxy, that verification needs a runner that registers directly.